Jus AI by Jus Mundi (Light Mode) is presented in the Claude marketplace with a claim about research time. Jus Mundi states that it can "Transform research from hours to minutes without sacrificing the accuracy your practice demands." The promise has two parts, shorter research time and accuracy that is kept, and it is Jus Mundi's own statement.